For a feature-sized change, `high` is the effort level, meaning the amount of work a scan does, that the README of the Claude Security plugin for Claude Code advises. The job involved is the scan of changes, which reviews a diff for security problems. A flaw elsewhere in the repository that the change plays no part in will not be reported by it; finding that is the work of a codebase scan.